**CMEK region status types**

A region's CMEK (customer-managed encryption key) status in the Claude API's beta Google-managed project data controls, for Claude on Google Cloud's Agent Platform, has one of five types:

- `not_configured`: no key is set for the region.
- `pending`: the region is validating the key, or the key passed and the region has not started to apply it. `error` gives why the latest validation attempt failed, or is `null` when none has.
- `active`: the key passed validation and the region applies it.
- `failed`: the region stopped retrying validation before the key passed.
- `suspended`: Anthropic has withdrawn or paused approval of customer-managed keys for the project.